**Side by side: Claude on Google Cloud Vertex AI and on Microsoft Foundry**

A company with accounts in both clouds can compare them on three levels. Vertex AI here is the offering called "Claude Models on Google Cloud (Google managed)".

**Missing from both.** Neither platform has the advisor tool, Managed Agents, self-hosted sandboxes, `inference_geo` data residency, Message Batches or the Models API. OpenTelemetry API spans are absent too. Those beta spans cover the Messages API and Managed Agents, and they go to destinations added through the Admin API or the Console, or on Claude Platform on AWS through Amazon's gateway with SigV4 and IAM or the Console. Tracing on Vertex AI and Foundry, as on Amazon Bedrock, relies on the beta SDK spans emitted inside the application.

**Missing from Vertex AI only.** Vertex AI has no web fetch, code execution, Agent Skills (Messages API), programmatic tool calling, Files API, MCP connector or message threads. Its server-side tools are tool search and the basic `web_search_20250305`, with `_20260209` dynamic filtering left out. Foundry offers the MCP connector and message threads in beta, the latter under the header `message-threads-2026-08-12`. Pairing a thread with server-side `fallbacks` is documented for the Claude API only. Code execution, Agent Skills, programmatic tool calling and the Files API on Foundry need a Hosted on Anthropic deployment.

**Shared: computer use.** Both platforms offer it. `computer_toolset_20260801` is the generally available tool and takes no beta header, while `computer_20251124` and earlier versions are beta on all five Claude platforms. Claude Opus 5.6 and Claude Sonnet 5.6 require the toolset, Bedrock included, and Claude Fable 5.2 and Claude Mythos 5.2 take it wherever computer use is offered. On Foundry, Opus 5.6 is Hosted on Anthropic only.